**Q: I assume we have to wire up the API and build our own scanning agent before Claude Security does anything. How long does that setup take?**

That step doesn't exist: Anthropic says Claude Security needs no API integration and no custom agent build. An admin enables Claude Security in the admin console. After that, a user opens it from the Claude.ai sidebar or goes to claude.ai/security, selects one of the organization's repositories, and starts a scan. The scan can also be scoped to a specific directory or branch instead of the whole repository. At the public beta launch, this was available to Claude Enterprise customers, and Anthropic published a Getting Started Guide with a full walkthrough.